The CMS Coverage connector in Claude, which searches Medicare Part B policies, suits several groups besides physicians and coders. Durable medical equipment (DME) suppliers look up Local Coverage Determination (LCD) policies by geographic region for wheelchairs, oxygen systems and CPAP devices. Healthcare policy researchers compare regional LCD variations and track national coverage decision-making. Medical affairs and market access teams research coverage landscapes for devices, procedures and treatments. Clinical trial investigators verify Medicare coverage status for procedures and services in their research protocols.